With a renewal conversation coming up, account manager Lukas suspects that a long-standing customer has gone quiet. He wants evidence for or against that feeling.

The engagement analysis step of `generate-account-plan`, a command in the partner-built Common Room plugin in Anthropic's `anthropics/knowledge-work-plugins` repository, is built around that question. Claude is told to pull all organization activity for the last 90 days, up to 50 activities, and to identify three things:

- whether engagement is growing, stable or declining
- which contacts are most active
- which channels those contacts are engaging through

Lukas should read the result with both limits in mind: the window is 90 days and the pull is capped at 50 activities. The findings appear in the plan's Engagement Analysis section, which also includes a comparison to 90 days prior if that data is available.